**Our service uses an organization-scoped key, so archiving its Claude Platform workspace won't affect it, right? Only workspace keys die?**

Both kinds lose access. Archiving a workspace archives, within seconds, every Developer API key created for it, and keys scoped to the organization can no longer act in that workspace. Your service's requests that target it will stop working, and there is no way back, because archiving can't be undone. Move the service to another workspace first.

The record survives: the workspace is deactivated but its historical data is kept for reporting, and the Admin API continues to list the workspace's keys, marked as archived.